Hosting matters when using Claude's web search on Microsoft Foundry. The variant hosted on Anthropic provides it through the Messages API on all models, with no basic-only restriction listed. The variant hosted on Azure lacks dynamic filtering (code-based filtering of search results), as does Claude Models on Google Cloud (Google managed). Messages API requests on those two platforms are limited to the basic tool, `web_search_20250305`.